Campaign execution, cross-channel content optimization, and Generative Engine Optimization (shaping web content so it serves both human readers and AI models that reference it) were the areas where one enterprise marketing company was, in particular, giving Claude more work. That company is Gradial, whose AI agents carry out marketing operations such as content authoring, asset tagging and QA. According to Anthropic's customer case study, the widening of Claude's role was happening across Gradial's execution stack, with those three areas receiving the most emphasis.